**Q: I'm stuck on a disputed decision in the MCP project and need to escalate. What should I prepare, and what will I get back?**

Escalation in the Model Context Protocol (MCP) project has three steps. First, document the decision, the options that were considered and the points of disagreement. Second, present that write-up with a clear ask to the escalation authority, which is the role that handles your type of issue, such as the Maintainer in scope for a technical disagreement in a pull request.

Third, the escalation authority responds in one of three ways: it gives binding guidance, it asks for more information, or it escalates the matter further. Escalate only when you are blocked, when the decision has project-wide effect, or when a project process requires it.